An organization asking "where will model inference for our developers run?" is choosing a Claude Code deployment option. The answer is either Anthropic itself, by way of Claude for Teams, Claude for Enterprise or the Anthropic Console, or a cloud provider such as Microsoft Foundry, Google Cloud's Agent Platform, Amazon Bedrock or Claude Platform on AWS. A team asking instead how to run Claude Code cloud sessions on its own compute has a separate need, and the feature to look at is self-hosted environments.